Two time conventions coexist on the **Analytics** page of the Claude government organization admin portal. Your browser's time zone governs the times displayed on **Overview**. UTC days govern the other tab, **Breakdown**, which is in beta. An organization owner whose browser is not set to UTC should keep this in mind when comparing dates across the two tabs.